Different goals for Claude Desktop extensions (local MCP servers packaged as `.mcpb` files) call for different controls on Team and Enterprise plans. Distributing an in-house extension through the directory takes an Upload. Holding members to approved extensions takes the Allowlist. Stopping extensions for the organization's accounts takes Block all, which is Enterprise-only and in beta. Restricting extensions on a particular computer takes Device keys, which an IT administrator sets. An organization can apply several at once, and since each one has limits, it should know them before relying on a list.